Nothing has moved for ten minutes in a run that renames files in a photographer's archive. The agent isn't broken: it is holding a tool call until a person decides on it, and the developer wants to decide without writing code.

In Claude Managed Agents, a call waits for approval when its permission policy is `always_ask`, or when the policy is `auto` and no determination was made. The beta `ant` CLI command below attaches an interactive terminal to the session:

```sh
ant beta:sessions connect <session-id>
```

While a call is waiting, the input line changes to **Allow tool call?** and offers three choices:

- **Yes**
- **No**
- **No, and tell the agent why**

The developer picks one, and the CLI sends the decision to the session. Pressing Ctrl+O shows tool inputs, which lets him check the rename before answering.